The "Language" section of Claude on web and desktop sets the display language of the app. Reaching it takes three steps. First the user clicks the profile icon in the lower left corner. Next the user goes to "Language". Finally the user chooses the preferred language from the supported options. The procedure is the same on both platforms.